**Q: When is it safe to wipe an engagement's state in Zoom Contact Center?**

Only when end-state logic is complete. That rule comes from the context-switching contract in the partner-built Zoom plugin for Claude, part of Anthropic's knowledge-work-plugins repository, and it applies to both clearing and archiving engagement state.

A switch to a different engagement is not the moment to discard anything. The same contract keys state by `engagementId` and restores it on each engagement context change, so the state has to remain available. In the plugin's architecture an engagement's status is `start`, `hold`, `resume`, or `end`; clear or archive the state only after your logic for the end state has finished.